Finance at a pest-control advice app asks a narrow question: when Claude declines a homeowner's query outright, does the company pay for that request? The developer's usage report counts every call as a cost, and the totals run slightly above the invoice.

On June 2, 2026, the Claude API stopped billing for a request that returns `stop_reason: "refusal"` without Claude having generated any output. Both parts of that condition matter. The stop reason has to be `"refusal"`, and no output can have been generated. The change did not cover a refusal that arrives after Claude has already produced some output.

To correct the report, log `stop_reason` for each response along with whether any output was generated, and count Claude API requests that meet both conditions as unbilled from June 2, 2026 onward.